Moving a product-review moderation feature from Claude Platform to Claude Platform on AWS looks like a copy job. The migration plan says to recreate the one shared identity that covers all the retailers and carry on serving everybody.

That step should wait. The feature is a non-promptable offering that provides Enterprise Frontier Safeguards (EFS) to end customers, the retailers. Its two allowances are stated for Claude Platform: serving all end customers, and covering them with one user profile marked as non-promptable. Even there, end customers who store their own safety data and review their own Safety Cases must be eligible and need separate profiles.

For a non-promptable offering on a cloud platform, including Claude Platform on AWS, ask your account team which requirements apply before you create any user profiles. Put that conversation ahead of profile creation in the migration plan.